The idea that people should be able to see their own financial data wherever they choose is the stated motive behind one personal finance connector in the Claude marketplace. The company holding that view also claims that its connector, which links its app to Claude, makes such access seamless. That company is Copilot Money, whose app tracks spending, budgets, investments, and net worth.